**Glossary for long agent sessions on Claude Opus 5.6**

**Cache duration.** How long a prompt cache entry on the Claude API lasts. The default is 5 minutes, and a 1-hour duration is available. Claude Opus 5.6 can be more likely to run long commands or tests, and the cache can lapse while one is in progress. Commands that run past 5 minutes call for the 1-hour duration. Its writes are priced higher, so match the duration to the workload.

**Compaction (beta).** A feature in which the model writes a summary of the conversation. In Anthropic's testing, Claude Opus 5.6 produced longer summaries than Claude Opus 5.5.

**`max_tokens`.** The limit a compaction summary has to fit within, spelled `maxTokens` in the Java and PHP SDKs and `MaxTokens` in C# and Go. For compaction on Claude Opus 5.6, use 16,000 or more. With effort at `xhigh` or `max`, use 64,000 or more and stream the response. At 4,096, Anthropic's tests often got no summary of a long conversation.

**On-demand compaction.** The application asks for the summary. The raised limit belongs on that request, and the application should handle the case where the summary is missing.

**Threshold compaction.** Compaction that happens at a token threshold. Here every request that turns compaction on needs the raised limit. A lower value can leave the summary cut short or absent, and no error reports it.

**Unnecessary check-in.** A pause by Claude Opus 5.6 that the task did not require, such as stopping over a minor side effect. A related behavior is abandoning work after taking another agent's warning as a rule. Anthropic provides sample text for the end of the system prompt that tells the model when to continue, when to check in, and when a user's permission is enough.